**Q: Upstream accepts mid-conversation system messages but refuses `cache_control` on them. Does Claude Code drop the system messages?**

It keeps them and relocates the marker. `cache_control` is the prompt caching marker, which Claude Code attaches to `system` blocks and to `messages` entries, including `role: "system"` entries added mid-conversation. When the upstream provider behind an LLM gateway rejects only that marker on a mid-conversation system message, Claude Code retries once with the marker moved to the last entry in `messages` that isn't a system message.

The new position applies to that retry and to later requests until Claude Code exits. A rejection of the `role: "system"` entry itself is handled differently: in that case Claude Code moves the system text into user messages.